**Assembling a `tools` array from several modules**

When different parts of an application each contribute tools to a Claude API request, two collisions are worth checking before sending. Two modules might each add the browser use tool, but a request allows only a single browser toolset entry. A module might also have picked an obvious label for its own web helper, and one label is ruled out: alongside `browser_toolset_20260801`, no other entry can be named `browser`.